**Forum thread: "Can I just convert the Python refusal-fallback sample to TypeScript?"**

**Question.** Our Node backend calls the Claude API through Anthropic's TypeScript SDK. I want refusal fallback, so that something takes over when a request gets refused. A colleague sent me a Python sample, and I also have some cached TypeScript notes from the claude-api skill. Which should I start from?

**Accepted answer.** Neither. Go to `https://github.com/anthropics/anthropic-sdk-typescript` and look in `examples/`. The refusal-fallback programs there are runnable and written in TypeScript, so they give you the exact syntax without a port. The same advice holds for anyone working in Python, Java, Go, Ruby, C# or PHP: use your own language's repository. Rust is the exception, as its repository has no refusal-fallback examples.

You will find three topics across those programs. One is registering middleware on the client side, another is fallback state, and the third is the server-side param. Keep the two sides apart as you read. On the server side the parameter is called `fallbacks`. The client-side examples work differently: they depend on middleware that you register.

As for your cached notes, check the cache date on them. The skill's language-specific files are cached content and may be outdated. They are what you turn to if a fetch fails because of network trouble or a changed URL. For current information, look at platform.claude.com or the SDK's GitHub repository directly.

**Reply from the asker.** Found the TypeScript programs, and I'm starting with the server-side `fallbacks` one.